**Q: Someone posted in Slack seconds ago and the search didn't find it. Is there a lag, or did I do something wrong?**

A lag is a likely explanation. The slack-search skill, which is part of the partner-built Slack plugin in the GitHub repository anthropics/knowledge-work-plugins, lists this among its common pitfalls: "Search is not real-time." Very recent messages, meaning those from the last few seconds, may not appear in search results. For the most recent messages, the skill says to use `slack_read_channel`, a tool that reads a channel's messages, instead of a search.